**Q: I'm getting `C3646: 'GetAudioJoinType': unknown override specifier`, and another error about the undefined type `YUVRawDataI420`, building against the Zoom Meeting SDK on Windows. Are these header problems?**

Yes, the Zoom plugin's Windows Meeting SDK checklist, in Anthropic's knowledge-work-plugins repository, treats both as include issues. Two of its items concern the SDK's own headers. The first is about order: `meeting_audio_interface.h` has to be included before `meeting_participants_ctrl_interface.h`. The second is about a header that may be missing: when your code uses raw video data, include `zoom_sdk_raw_data_def.h`. The same group of checks also says that `#include <windows.h>` should come first in every file, with `#include <cstdint>` directly after it.